A trade study, in the definition given by the trade-study-report skill of the Claude for Manufacturing plugin, is the formal way an engineering team chooses between design options. It has five parts. There are criteria that matter and weights expressing how much each one matters. The options are scored against each criterion, a weighted total ranks them, and a memo defends the pick in review.